A consultant building a small status report for a client only needs the first handful of trace export targets, and he wonders which settings he can pass when reading them. In the Anthropic Terraform provider, which is in public beta, the `anthropic_beta_telemetry_destinations` data source takes three arguments, all optional.

`max_items` is a number that caps how many items are fetched. When it is unset or 0, all items are fetched. `betas` is a list of strings sent in the `anthropic-beta` header, in addition to the provider's own `betas`. `workspace_ids` is a list of strings that narrows the results to destinations covering at least one of the given workspaces.

The consultant needs only the cap:

```hcl
data "anthropic_beta_telemetry_destinations" "sample" {
  max_items = 5
}
```

Removing that line, or setting it to 0, returns every destination.